**TRES Finance cost basis strategies: it's just FIFO, LIFO and average cost, right?**

No, there are six. According to the tres-cost-basis skill in the TRES Finance plugin for Claude Code, the `CostBasisStrategy` enum accepts `FIFO`, `FIFO_IMPAIRMENT`, `LIFO`, `AVG`, `MAX_GAINS` and `MAX_LOSSES`. The three you named correspond to `FIFO`, `LIFO` and `AVG`. The other three are `FIFO_IMPAIRMENT`, which is FIFO with impairment accounting support, and the pair `MAX_GAINS` and `MAX_LOSSES`, which sell the lowest-cost and highest-cost lots first respectively. The mutation `updateCostBasisStrategyByDate` takes one of these six values as its `defaultStrategy` argument.